On Friday afternoon a bookkeeper for a driving school faces a week's backlog: nine students have paid for lessons, and there are fuel and repair receipts to enter. Entering them one at a time and matching each payment to its bill is slow.

The Zoho Books plugin for Claude handles batches like this. Its Claude marketplace listing describes a feature called "Record payments and expenses", which lets a user record several customer payments or expenses in one request. The listing also states that "Claude records each payment against the right invoice." With Zoho Books connected to Claude, the bookkeeper could put the nine student payments into a single chat message, then send the fuel and repair expenses as another request, instead of opening each record manually in Zoho Books.